A user who needs to keep a Claude for M365 conversation, for example because a Microsoft 365 update on Windows can leave the add-in's chat history unlisted, can save it as a file. The result may not be word for word: long conversations can have some earlier messages replaced by summaries. Importing the file into the add-in later is not possible. The command is in the ⋮ menu and is called **Download Transcript**.